**My understanding is that, with TestDino's manual test skill, Claude is meant to look around before it changes anything. Have I got the order right?**

Yes. Once `projectId` (the project's identifier) is known, the preferred flow of the TestDino plugin's testdino-manual-tests skill puts lookup ahead of editing. Claude first finds the destination suite with `list_manual_test_suites`, when that is needed. Next it inspects existing cases using `list_manual_test_cases` or `get_manual_test_case`. Edits come last, through `create_manual_test_case`, `update_manual_test_case`, or `create_manual_test_suite`. For example, a request to revise a login case would have Claude locate and inspect that case before calling `update_manual_test_case`. The suite lookup is conditional, and the skill calls this sequence its preferred flow.